# Design note: output formats for the memory tool's `view` command

An application that backs Claude's memory tool with its own storage must decide what text `view` returns. The command accepts either a directory or a file, and each has a recommended layout.

## Directories

The response opens with a header, then gives one line per entry:

```text
Here're the files and directories up to 2 levels deep in {path}, excluding hidden items and node_modules:
{size}\t{path}
{size}\t{path}/{filename1}
{size}\t{path}/{filename2}
```

Here `\t` stands for a tab between size and path. Sizes appear in readable form, for example `5.5K` or `1.2M`. Depth is capped at 2 levels. Hidden items, meaning files that start with `.`, are left out along with `node_modules`.

## Text files

A file response starts with `Here's the content of {path} with line numbers:`. Every line after it carries a number, a tab and the content. The number occupies 6 characters, sits flush right with spaces as padding, and counts from 1:

```text
Here's the content of /memories/notes.txt with line numbers:
     1	Hello World
    10	Line ten
   100	Line one hundred
```

## Requests to plan for

Two kinds of call go beyond a simple full-text read. Claude's tool description states that `view` displays image files with the extensions `.jpg`, `.jpeg` and `.png`, so image paths can arrive at the handler. The description also states that the text view of any file longer than 16,000 characters is cut short. A handler should therefore be ready for later calls that use `view_range` to request specific lines of a long file.